**`claude-3-haiku-20240307` and the Claude Haiku 3.5 IDs**

`claude-3-haiku-20240307` identifies Claude Haiku 3 on the Claude API. Claude Haiku 3.5 has two identifiers there: the dated ID `claude-3-5-haiku-20241022` and the alias `claude-3-5-haiku-latest`. Both models are retired. When migrating to Claude Haiku 5.5, each of the three strings gives way to the same value in the `model` field of a Messages API request:

```json
{
  "model": "claude-haiku-5-5",
  "max_tokens": 16000,
  "messages": [{ "role": "user", "content": "..." }]
}
```

The ID is one of several changes that the migration requires.